Blank labels keep appearing in a podcast app's episode tagger. The prompt asks Claude for one genre word, such as "comedy" or "news", and the developer allowed only a handful of tokens for the reply because one word needs no more.

The limit is `max_tokens`, the Claude API cap on one response. Thinking, the reasoning that a model does before it answers, counts toward that cap, and many Claude models think by default. With a tiny cap, the response can end during thinking, before any text appears.

Raise `max_tokens` to leave room for thinking, even though the visible answer is a single word. A larger cap is not itself a charge: billing is for the tokens generated, not for the cap. To reduce the tagger's cost, lower the effort parameter, since lower effort usually generates fewer tokens.